Kwame's review documents are scattered: the framework is in his downloads, the rating wording is an email attachment, and the template sits on his desktop. He wants Claude to turn them into one process managers can run, and he isn't sure how to hand them over.

Claude Cowork uses a working folder for this. Kwame drags four files into one folder on his machine:

```
People/perf-cycle
  performance-framework-2026.pdf
  rating-definitions.docx
  review-template.docx
  manager-cycle-instructions.pdf
```

He then gives Claude access to that folder in the Claude desktop app and asks it to build a `/manager-review` skill, a reusable review process for managers. The folder works in both directions. Claude reads the framework, rating definitions, template and cycle instructions from it, and writes the finished skill file back to it.